**Which Zoom skill wins when several signals match**

When a query shows more than one product signal, the sample router in the Zoom plugin's `zoom-general` skill settles it by priority. A custom meeting UI signal comes first and selects `zoom-meeting-sdk-web-component-view`. After it rank `zoom-mcp`, `zoom-rest-api` and `zoom-video-sdk`, with `zoom-general` as the fallback. That ordering is implemented by `pickPrimarySkill`. OAuth and webhook signals add secondary skills instead, without duplicates, through these lines of `buildChain`, where `s` holds the detected signals:

```ts
const chain = [primary];
if (s.oauth && !chain.includes('zoom-oauth')) chain.push('zoom-oauth');
if (s.webhooks && !chain.includes('zoom-webhooks')) chain.push('zoom-webhooks');
return chain;
```